# Incident review: a Python research assistant on the Claude API

**System.** A Python service answers market-research questions over multi-turn conversations with Claude Opus 5.6. It combines web search, which is one of the server tools, with JSON outputs (`output_config.format`), which make the response follow a schema. It also uses prompt caching on each conversation thread.

**Finding 1: some reports held preliminary content.** The service read results with the Python SDK's parse helper, which reads the first `text` block. When server tools are involved, an earlier block can hold text or even JSON that Claude wrote around a tool call. The JSON to use sits in the last `text` block. The TypeScript parse helper has the same first-block behavior, so a port to TypeScript would not have helped.

*Action:* requests with server tools now call `client.messages.create()`, and the service picks the final `text` block and parses it.

**Finding 2: follow-up turns lost their cache.** The service chose a schema per question, one for company profiles and another for competitor tables. Each switch changed `output_config.format`, and changing that field invalidates any prompt cache for the conversation thread.

*Action:* each thread now keeps the format it started with.

**Finding 3: the first proposed fix carried a latency risk.** One proposal merged every report type into a single very large schema so the format would never change. The API compiles a JSON output schema before Claude runs, and a large schema can add latency at that step.

*Action:* the shared schema was trimmed to the fields that downstream code reads, and response time was measured before release.